**Switching between text and voice in Claude**

Switching between text and voice is possible within a single Claude conversation. Voice mode, in which the user speaks and hears Claude's responses, and typed chat share the previous context, so nothing is lost at the change. This is useful when a conversation begun by typing should continue hands-free, or when something specific, such as a URL or code, has to be typed mid-conversation.